The standalone Claude Science app can't be downloaded anymore. That covers every case, including reinstalling it after an uninstall and setting it up on another computer. This doesn't block the move to Claude Science in Claude, because adding saved app work at claude.ai/move-claude-science requires neither the app nor access to it. On Team and Enterprise, an admin may need to allow adding work first, and organizations with HIPAA compliance enabled can't add work after March 31, 2027.